A junior developer is defining a type for what Zoom sends back after a token request, and he needs to know which fields to expect for a backend app and for an app where users sign in.

The Zoom plugin's Authentication Guide, in Anthropic's `knowledge-work-plugins` repository, shows this Server-to-Server OAuth response:

```json
{
  "access_token": "eyJhbGciOiJIUzI1NiJ9...",
  "token_type": "bearer",
  "expires_in": 3600,
  "scope": "meeting:read meeting:write user:read"
}
```

Here `expires_in` is in seconds, so 3600 is one hour, and `scope` is a single string with the scopes separated by spaces. In User OAuth 2.0, the response to exchanging an authorization code has these same four fields plus a `refresh_token`. His type needs `refresh_token` for the user flow, while the Server-to-Server response shown does not include one.